A developer who looks for a way to delete a workspace in the Anthropic Go SDK (anthropic-sdk-go) finds no `Delete` method on `client.Organization.Workspaces`. The service offers `New`, `Get`, `Update`, `List` and `Archive`. Archiving is a POST to /v1/organizations/workspaces/{workspace_id}/archive that needs only the workspace's ID as a string and yields an `*anthropic.Workspace` and an `error`. The call for it is `client.Organization.Workspaces.Archive`.

```go
workspace, err := client.Organization.Workspaces.Archive(ctx, workspaceID)
```